# Decision guide: which `claudeAiImport` attribute fits in Claude Desktop on 3P

`claudeAiImport` (object, since 1.10628.0) governs how Claude.ai chats and projects and earlier sessions on the device enter Claude Desktop on 3P, the third-party deployment of the app. Its attributes are `enabled`, `exportEnabled`, `allowedOrganizationUuids`, `automatic3pImport`, and `bannerBehavior`.

**Users should import only from certain Claude.ai organizations.** Turn on `enabled` and put the organization IDs in `allowedOrganizationUuids`. Import then happens by sign-in only. The list narrows `enabled` and switches nothing on alone. An empty or unreadable list permits no organization, so no import is offered, while a null or empty string counts as unset. Every import is reported with its organization's ID to your OpenTelemetry collector, which receives it when `otlpDesktopLogLevel` is `info`.

**Earlier third-party sessions should carry over without user action.** Use the boolean `automatic3pImport`, a one-time background copy that ignores both `enabled` and the organization list. Unset means off, except in Admin Console organizations. Outside the Admin Console, also set `deploymentOrganizationUuid`; only sessions stored before then are copied. Most copied chats and tasks continue without confirmation, and more arrives unasked:

- Memory, global and project instructions, Instructions for Claude, and project descriptions, used at once and unreviewed.
- Project and task folders, which Claude can read and change.
- Scheduled tasks, which run if they were on. One in Auto or bypass permissions mode gets Auto mode if its tab offers it (`autoModeEnabled`).
- Artifacts.
- Uploaded plugins, which can run programs, unless `userPluginUploadsEnabled` is off.
- Saved skills, unless `skillCreationEnabled` is off.

**Users should be prompted.** With import enabled, `bannerBehavior` sets the prompt on a new chat or task: `show` always, `detect` (the default) when earlier Claude sessions are found, or `off`.